**Does anyone have a minimal Python example for warming up the Claude prompt cache before users show up?**

Cache pre-warming with the Anthropic Python SDK takes one Messages API call, here with `claude-opus-5-6`:

```python
client = anthropic.Anthropic()

prewarm = client.messages.create(
    model="claude-opus-5-6",
    max_tokens=0,
    system=[
        {
            "type": "text",
            "text": "You are an expert software engineer with deep knowledge of distributed systems...",
            "cache_control": {"type": "ephemeral"},
        }
    ],
    messages=[{"role": "user", "content": "warmup"}],
)
print(prewarm.stop_reason)  # "max_tokens"
print(prewarm.content)  # []
print(prewarm.usage)
```

Setting `max_tokens=0` makes the API write the cache and return without generating output. The `cache_control` breakpoint sits on the system block, which real requests share, while `"warmup"` is a placeholder that is never answered. Expect `stop_reason` to be `"max_tokens"` and `content` to be `[]`.